**"You've hit your session limit" and "You've hit your weekly limit" in Claude Code**

These two messages, "You've hit your session limit" and "You've hit your weekly limit", mean the developer has used up a seat-based usage window on a subscription plan. The window is shared across all models, so choosing another model with the `/model` command doesn't restore access. Each message shows when the window resets. They differ from the model-specific Opus and Sonnet limit messages, where switching to a model outside that family does work.